An IT administrator at a fashion retailer keeps an inventory of the add-ons that staff want to connect to Claude. The loyalty team has asked for one that works with their Voyado data, and the administrator needs to write down exactly which tools come with it.

The add-on is Voyado Customer Engagement, a plugin in the Claude marketplace. Its listing names three tools, which the administrator copies into the inventory with their exact spelling:

- `FindDataTool`
- `RunDataTool`
- `SuggestImprovementTool`

The listing gives these names under its "Tools" heading. For the inventory's purpose column, the administrator draws on the plugin's general description, which says that users can ask questions about their Voyado Customer Engagement data, analyze performance, and build dashboards, summaries and briefs. The description also mentions an optional tool for sending improvement suggestions to Voyado.